**The "Tell Claude what to change" box**

"Tell Claude what to change" is a box on a custom widget's page in Claude for Android, used to change or fix that home screen widget. The page opens by tapping the widget outside its buttons or by tapping it in Artifacts. Asking Claude in the chat where the widget was made works as well. If a widget can't load or a new version can't be installed, a "Fix with Claude" option may appear. Custom widgets are in beta on the Pro, Max, and Ultra plans.